**A teleport finds the cloud session but doesn't open it**

Teleporting pulls a cloud session into your terminal, whether through `/teleport`, `claude --teleport`, or a selection in the `/tasks` list. When the session exists but its conversation history can't be read from Anthropic's servers, Claude Code leaves it unopened, and `claude --teleport <session-id>` ends with exit code 1. Repeat the teleport; a second identical failure should be reported. From v2.1.296, the text that identifies this case is `Failed to fetch session from Sessions API: Failed to fetch session logs`.